**Q: I gather Arborgold wasn't Caylent's only reported result with Claude, and that some gains weren't even about migration. Do I have that right?**

Yes on both counts. Besides the Arborgold migration, the AWS consultancy Caylent reported completing database migrations 58% to 82% faster across four additional customer engagements. The 58% figure came from a global enterprise SaaS customer, which also eliminated $600,000 in annual licensing.

The gains outside migration were in cloud operations. In Anthropic's case study, Caylent reported that with Claude it expedited 70% of cloud operations remediation work and cut mean time to resolution by 40%.